Archive Tunnel Certificate, a beta Claude Admin API endpoint that is deprecated in favor of `/v1/tunnels` on the Claude API, takes two path parameters, both strings. `tunnel_id` is the ID of the Tunnel, and `certificate_id` is the ID of the Tunnel Certificate to archive.

```
POST /v1/organizations/tunnels/{tunnel_id}/certificates/{certificate_id}/archive
```

The endpoint also accepts two headers: `anthropic-version`, an optional string, and `anthropic-beta`, which existing integrations set to `mcp-tunnels-2026-05-19` during the migration window.